**Q: What values can I use to pick a model in the Claude Messages API?**

The `Model` type names the model that will complete your prompt. Its definition in the Messages API reference reads:

```
Model = "claude-opus-5-6" or "claude-sonnet-5-6" or "claude-fable-5-2" or 18 more or string
```

Three listed values appear by name, `"claude-opus-5-6"`, `"claude-sonnet-5-6"` and `"claude-fable-5-2"`, and 18 more listed values follow them. The definition ends with `string`, so the type also allows a plain string beyond the listed identifiers. Anthropic's models overview page has additional details and options.